Where does the file itself go? A developer at a wedding venue is bundling a season's catering contracts into one submission to Claude. She has been copying each contract's words into the prompt by hand, which loses the pricing tables' layout.

With the Message Batches API, which takes many requests in one call, she can send the PDF itself. Inside each request's `params.messages`, the user message holds two content blocks. A `document` block comes first and carries the base64-encoded PDF. A `text` block follows with the question. In Python:

```python
import base64

with open("document.pdf", "rb") as f:
    pdf_data = base64.standard_b64encode(f.read()).decode("utf-8")

messages = [
    {
        "role": "user",
        "content": [
            {
                "type": "document",
                "source": {
                    "type": "base64",
                    "media_type": "application/pdf",
                    "data": pdf_data,
                },
            },
            {"type": "text", "text": "List the price per guest for each menu."},
        ],
    }
]
```

Claude receives each page as an image alongside its extracted text, so tables and charts can be asked about too.